A script plus a baseline number is the entry ticket for hill-climbing a Claude-powered app. Take a developer who wants a summarization feature to do better but has no command that scores it: any prompt rewrite would be a guess, with nothing to show whether it helped. `/claude-api hillclimb` halts in this situation and sends the developer to the flow that supplies the missing pieces, `/claude-api build-eval`. The climb starts only after that flow has delivered both items.